**`ValueError(f"Unknown or unimplemented member: {name}")`**

This exception closes an example Python dispatcher for the Claude API's browser use tool (`browser_toolset_20260801`). It fires when Claude names a member tool that has no handler.

```python
def handle_browser_action(name, tool_input):
    if name == "type":
        return f"typed: {tool_input['text']}"
    raise ValueError(f"Unknown or unimplemented member: {name}")
```

The loop that runs the turn catches it and sets the result's content to `f"Error: {err}"` with `is_error` set to `True`. A member that your application disabled must likewise be answered with an error result, never dropped.